Guessing at command names is how Dmitri, a student on his first web project, explores Claude Code. He types a slash and a word that sounds plausible, and sometimes the list of commands is replaced by a single line of text.

That line is the command menu's no-match message. Claude Code filters the `/` menu while he types, and when nothing matches, it shows:

```
No commands match "/name"
```

The message doesn't always mean the command is imaginary. Claude Code leaves most commands that aren't available to him out of the menu, and it hides a few available ones, such as `/heapdump`, until their full name is typed. Dmitri's best next step is to type `/` alone and browse the commands available to him.